**The eSafety Commissioner: background for Claude users in Australia**

Anthropic gives Claude users in Australia information about the eSafety Commissioner alongside its own reporting channels. The eSafety Commissioner is the independent online safety regulator of the Australian Government. Its role has two parts: helping to safeguard Australians who are at risk of online harms, and promoting online experiences that are safer and more positive.

Five of the Commissioner's functions are described below, grouped by whether they inform people or protect them.

*Informing and educating.* The Commissioner raises public awareness of online safety issues. That work covers how risks can be prevented, how harms can be dealt with, and which pathways to support are best. It also empowers individuals and communities by way of training and education. A third function is publishing: the Commissioner produces information and advice that is free, based on evidence and easy to use, written for general audiences and for diverse ones.

*Protecting and investigating.* The Commissioner holds legal powers, and it uses them to protect Australians across most online services and platforms. It does so via its complaints reporting schemes. It also investigates complaints, and it helps to stop online risks, remove them and limit their impact.

The reach of those legal powers is "most" online services and platforms rather than every one of them. The five functions are also not a complete list, and further information is available on the eSafety Commissioner's own website.